Connector calls in Claude Desktop became stricter for third-party (3P) deployments in v18.19841.1 (2026-12-01). The app refuses a call to any tool that the connector's server didn't list when it last connected. When a reconnect brings renamed tools, the user starts a new session. When it brings fewer tools, the user quits and reopens Claude once the server or gateway lists them all again.